A direct clash between a planned activity and a company's privacy policy has to be fixed before the work goes ahead, and the fix is either to update the policy or to redesign the activity. For that reason a hedge such as "proceed with caution" is not an allowed answer. Claude is instead instructed to label the activity **STOP**, under Step 4 of `/privacy-legal:use-case-triage`, a privacy-legal plugin skill in Anthropic's claude-for-legal GitHub repository.